If Claude halts in a Slack thread and reports that it couldn't finish because the limit is reached, the organization's Claude Tag usage has hit its monthly cap. The person who made the request can ask an admin for a higher amount, which gets entered at `claude.ai/admin-settings/usage/claude-tag`. The setting being changed on that usage page is the spend limit.